Who looks at concerning activity once the new setup is live? A university IT lead asks this while rolling out an internal course-scheduling helper. Her staffing plan assumes that Anthropic's people keep reviewing prompts and responses, so she has assigned nobody.

The plan needs a change if the workspace uses Enterprise Frontier Safeguards (EFS), a beta feature on Claude Platform on AWS. Under EFS, Anthropic Human Review is always off. Saving the EFS setting in the Claude Console turns it off for the workspace. Once that change takes effect, the small, specialized team at Anthropic that does this review no longer reviews the workspace's new prompts and responses.

From then on, reviewing Safety Cases is her own team's job. Anthropic sends Safety Cases to the bucket selected under **Safety Case and Transcript storage**, where her team can read them. She should name reviewers before saving on the Data retention page.